**Does session data stay on my server during a risk check?**

*We self-host Claude Managed Agents, so I've been assuming risk detection runs entirely inside our network.*

That assumption is wrong. Risk detection works by having Claude review your agents' sessions, and Claude is called through your inference provider. A check sends that provider the content of each session it reviews. This includes any credential that shows up in a tool result: if a tool's output contained a credential in a reviewed session, it's part of what gets sent. Keep this in mind when you choose which agents risk detection covers.